**Q: Since mcp-server-fhir runs locally, the records it fetches never leave my machine. Correct?**

No, only one leg of the traffic is direct. mcp-server-fhir, the experimental FHIR server in Anthropic's anthropics/healthcare repository, runs as a subprocess on the user's machine, so FHIR API calls pass straight between that process and the electronic health record (EHR) system. The results of its tools, however, go back to the calling agent and become part of that agent's conversation with its LLM provider. The server's README says to handle that second leg under the appropriate agreement for your deployment, and it also states that the README itself is not compliance advice.